The Compliance API, while it is on for an organization, provides an audit trail for Agent Skills through its Activity Feed. The feed records when Skills and Skill versions are created or deleted, covering changes made from the Claude Console, a CLI sign-in, or a Developer API key. Recording happens only while the Compliance API is on. Operations performed while it is off are never logged and can't be recovered later, so setup has to come before any reliance on the feed.